Three pieces have to be built by the developer before Claude's shell requests can be carried out: a shell process, a command timeout and safety checks. Adding the tool definition to an API request supplies none of them. What Claude contributes is the choice of command, which your code then executes and reports back in a `tool_result` block. This division of ownership is how the bash tool on the Claude API works.